A legislator's aide is weighing whether an industry document speaks for a whole sector or only for its largest players. For the "State of Electronic Music" report, the head of the partner organization has given his view. Michael Kill, CEO of the Night Time Industries Association (NTIA), said in Anthropic's case study on Audience Strategies, "The report now truly represents the full spectrum of the electronic music ecosystem." He noted that this broader representation gives the report additional credibility with policymakers, and the case study says it makes the report a more powerful tool for advocacy. The wider coverage followed from Audience Strategies using Claude to synthesize interview material, which brought in more voices from underrepresented communities and emerging scenes. The NTIA produces the report together with Audience Strategies.